At a newsroom, an editor rewrote the instructions for the Slack assistant, and minutes later the old wording was back. A style-guide script had read the instructions earlier, added a line, and saved its stale copy over the edit.

The Claude Tag API (beta, Claude Enterprise organizations only) does not stop this. When two callers change the same Claude Tag setting or the same Claude Tag Bundle's instructions, timing decides the result. For writes that come one after the other, the last one wins. No request accepts a precondition, so a write replaces whatever changed since the caller's read.

An overlap behaves differently. If the other change lands while the script's request is running, that request can return a `409` conflict error.

The script should read immediately before writing to narrow the gap, and it should handle `409` as a possible outcome.